Opening a Chat or ZVA channel in a Zoom Contact Center Android app involves an explicit login step. This differs from the video channel, where login is typically internal. The Zoom plugin for Claude, in its Android SDK lifecycle guide, sets the order for these two channel types as logging in and then fetching the UI, which means calling `login()` before `fetchUI()`:

```
login()
fetchUI()
```